**A repo's Code Review update shows no monthly spending cap. Is that repo unlimited now?**

Not necessarily. In the Compliance API's `claude_code_review_repository_updated` activity, `monthly_limit_usd_cents` is the repository's own monthly Claude Code Review spend limit after the change. It is absent when the repository has no limit of its own, and in that case the organization's default applies if one is set. You'll find the default as `repo_monthly_limit_usd_cents` on the `claude_code_review_config_updated` activity. To see what changed, compare with `previous_monthly_limit_usd_cents`, the repository's limit before the change, which is absent when none was set. These amounts are in US cents, so a value of 5000 means $50.